Handing infrastructure to a vendor leaves a company in the role of controller, because the company still determines the purposes for which data is processed. Two consequences follow: a data processing agreement (DPA) is required whenever personal data flows to that vendor, and the purpose must still go through privacy triage. This position, a reply to the claim that "the vendor handles all the privacy", belongs to the `use-case-triage` skill in the privacy-legal plugin of Anthropic's claude-for-legal GitHub repository.